**Matching the `url` in `.mcp.json` to a directory listing**

The `url` in a Claude plugin's `.mcp.json` should be the same URL as your MCP server's listing when that server is already in Anthropic's directory. With matching URLs, someone who has both your connector and your plugin sees one set of tools rather than two. If the listed server is at `https://mcp.example.com/mcp`, the plugin's file reads:

```json
{
  "mcpServers": {
    "expenses": {
      "type": "http",
      "url": "https://mcp.example.com/mcp"
    }
  }
}
```